Project tags on a classic claude.ai project normally pass to the upgraded project, the one that an upgrade creates in the new projects experience. The exception is tied to a date: projects upgraded on or before November 30, 2026, might need their tags added again. When re-adding them through the beta project tag endpoints, use the upgraded project's ID.